Grok Build, an AI coding platform powered by Claude, is available through Claude Marketplace. Customers who are eligible can put a portion of their Anthropic commitment toward the purchase. The option depends on eligibility and covers only part of the commitment. The listing directs organizations to contact the team to find the right path for them.